**The message had a finished paragraph, then an incomplete `tool_use` block, then the socket closed. Where's my restart point?**

Restart from the paragraph. A streamed Claude message can contain several content blocks, and not all of them survive an interruption. A `tool_use` block that was cut off midway cannot be partially recovered, and the same is true of a `thinking` block. What you can do is resume streaming from the most recent `text` block, which in your case is that paragraph. Leave the unfinished tool call out of the content you carry forward. One exception overrides this: if the Messages API request used strict tools or structured outputs, discard the partial output entirely and send the request again.